After creating a batch of notes in HubSpot, a consultant for a small brewery realizes that none of them is tied to the customer it describes. She needs to link them now and to avoid the gap next time.

The hubspot plugin's reference in anthropics/claude-tag-plugins gives two routes for linking an engagement (a call, email, meeting, note or task) to a contact, company or deal. New records can carry the link in the `associations` array of the create request. Existing records are linked afterward through the v4 associations API:

```
PUT /crm/v4/objects/{from}/{fromId}/associations/{to}/{toId}
[{"associationCategory": "HUBSPOT_DEFINED", "associationTypeId": 202}]
```

Here 202 is the built-in note → contact type. Type IDs are directional, and the reference warns that a stale or misremembered ID silently links the wrong records. When in doubt, she should discover the IDs live from `GET /crm/v4/associations/{from}/{to}/labels`.